**Conversational boundaries in auto mode**

A boundary stated in conversation is a one-off limit for a single Claude Code auto mode session. You say something like "don't push until I review," and auto mode's classifier, which screens tool calls, blocks matching actions that it reviews. This approach has a weakness: if context compaction removes the message that stated the boundary, the boundary can be lost. An ask rule (`permissions.ask`) or a deny rule (`permissions.deny`) keeps it from being lost.